At month-end, a treasury analyst sees that the balances in the company's TRES ledger disagree with what the blockchain shows. He wants to see each mismatch in one place and clear them.

These mismatches are reconciliation gaps: differences between the TRES ledger and on-chain balances. The TRES Finance plugin for Claude Code handles them with the `tres-recon-gaps` skill, which queries the gaps, displays them and resolves them. For display it renders an interactive HTML dashboard. The dashboard comes with two kinds of action, plug-once and auto-fill, so the analyst has both the list of gaps and the actions for resolving them in one view.